Two spellings select the model for a Claude API Messages request in Ruby: the symbol `:"claude-opus-5-6"` or the constant `Anthropic::Model::CLAUDE_OPUS_5_6`. This example uses the symbol, sends one user message with `max_tokens` set to 1024, and prints only the text blocks of the reply. The method that sends the request is the Anthropic Ruby SDK's `messages.create`.

```ruby
anthropic = Anthropic::Client.new

message = anthropic.messages.create(
  max_tokens: 1024,
  messages: [{role: "user", content: "Name three gemstones."}],
  model: :"claude-opus-5-6"
)

message.content.each do |block|
  puts block.text if block.type == :text
end
```